Priya maintains a desktop agent that her company's staff use for everything from sales lookups to bug triage. It has forty Model Context Protocol (MCP) servers configured and connects to all of them at launch, so most conversations carry tools nobody asked for.

The MCP pattern that fits is dynamic server management. It takes progressive discovery, the practice of loading tool definitions into the model's context only when needed, and applies it to whole servers. Her host application, the program that runs the model and connects to servers, would do three things:

1. Keep a registry of available servers with a high-level description of each.
2. Connect to a server only once the model decides it needs that server's capabilities.
3. Disconnect servers that no longer matter to the current task, which frees context.

A sales question then brings in the CRM server and leaves the bug tracker unconnected.